A procurement lead at a telecom carrier is vetting a supplier that wants to advise her company on AI, and she asks whether the supplier uses the tools it recommends. One such supplier is World Wide Technology (WWT), the subject of an Anthropic customer case study on Claude Code. WWT is a large, privately held global technology solutions provider in North America with more than 35 years of experience. It delivers AI and data, cloud, cybersecurity, networking, data center and automation solutions to enterprises, public sector organizations and service providers. On her question, the case study says WWT runs as its own "customer zero" for Claude: it proves each use on its own business first and then brings that experience to the organizations it serves.